Diego, a graduate student, compares several language models on desktop tasks. He does not want a Mac automation layer that ties him to one model, and he would like to give an agent a picture of the screen in only some of his runs.

The Claude marketplace listing for MacOS-MCP addresses both points under a feature it calls "Bring Your Own LLM/VLM," where LLM is a large language model and VLM is a vision-language model. According to the listing, MacOS-MCP works with any language model, so by that claim Diego can keep the same MCP server while he changes the model driving it. The listing also says that the server optionally provides visual snapshots when needed. Visual snapshots are therefore an option rather than a fixed part of every interaction, which suits runs with and without images.